# Worked Example: A Compound Question to Mintlify's Assistant

Anthropic's case study of Mintlify, a developer documentation platform, illustrates the platform's AI assistant with this developer question:

> "How do I set up authentication with SSO and then customize the user profile page?"

The question contains two tasks in sequence. The assistant, which was built on Claude Opus 4.5 and included on every Mintlify documentation site at the time of the case study, handled such queries in the way described below.

1. It broke the compound question down. In this example the parts are SSO authentication and profile page customization.
2. It pulled from multiple documentation sections.
3. It delivered a coherent, step-by-step answer.

Its answers drew on documentation, code examples and live API schemas. The assistant fetched those schemas through tool use, which kept responses in line with the current state of each customer's product.

Context size mattered for this kind of work. Documentation sites often run to hundreds of pages covering APIs, SDKs, tutorials and reference materials, and the case study called the 200k context window of Opus 4.5 essential. Mintlify could process an entire documentation codebase in a single request instead of chunking it and losing context, which produced more accurate, contextually relevant answers.

Human developers are only part of the audience, since the case study says Mintlify documentation sites receive as many requests from AI agents as from people. Among the humans, one enterprise customer saw developer satisfaction scores climb from 3.8 to 4.6 out of 5 after implementing the assistant, and instant answers during off-hours were particularly appreciated. For customers with thousands of API developers, the case study reported hundreds of support hours saved monthly.